Every few months an executive at a hotel group asks Hana how the Claude rollout is going, and she scrambles to paste a chart into an email. The replies suggest that nobody can picture what the chart means in daily work. Anthropic's advice for Claude Enterprise administrators addresses both problems.

First, pair quantitative data with qualitative examples. Alongside adoption figures from the Admin dashboards and survey results on hours saved, Hana includes short case studies from team leads that illustrate real impact, such as the events manager's account of how her team's work changed. Second, establish a regular reporting cadence to keep stakeholders informed, for example quarterly business reviews. With a review on the calendar each quarter, Hana collects the numbers and the team leads' stories ahead of time instead of answering ad hoc requests.